Progress updates, thinking summaries, thinking titles and a custom message tool each show a Claude user something different in the middle of a task:

- Progress updates (Messages API, display setting in beta): a status line for each tool-call step, with reasoning hidden.
- A summary of the thinking: shows the reasoning too.
- Thinking titles: a status line while Claude thinks.
- A custom tool that sends a message: exact text partway through, such as code.